Segmentation comes before any batch estimate in a Claude API cost review, because a usage profile grouped only by model cannot show which traffic is batchable. It has three parts. Grouping by `service_tier` identifies the traffic that already runs as batch. A finer `time_bucket_width` exposes spikes that come from scheduled jobs. The third part is a question for the application's owner, who has to say which of the remaining traffic can wait for its results.